**`create_pr`, `review_pr`, `merge_pr`: one tool instead of three**

`create_pr`, `review_pr` and `merge_pr` are related operations that are better grouped into one custom tool with an `action` parameter in Claude Managed Agents (beta). Fewer, more capable tools reduce selection ambiguity and give Claude a tool surface that is easier to navigate. The combined tool's input schema could look like this:

```json
{
  "type": "object",
  "properties": {
    "action": { "type": "string", "description": "One of create, review or merge" }
  },
  "required": ["action"]
}
```